A weekly digest bot at a mapping company turns Claude Platform events into readable sentences. For one event type, the developer drafted the wording "a person at Anthropic preserved content" and wants to know whether it is always true.

It is not. The event is `cmek_preserve`, the Access Transparency event that records a CMEK content preservation. On July 10, 2026, the Access Transparency documentation clarified that this event is written whether a human reviewer or an automated safety pipeline initiated the preservation. The event's presence alone does not show that a person started it, so the digest should say "content was preserved."

The same update documented two preservation reason codes, `policy_violation_investigation` and `csae_report`, which the bot can map to labels. It also added a filter example and an example event payload, useful as a model for the bot's query and as a test fixture.